"It's encrypted, so read-only teammates can't see anything, right?" The question comes from a developer of a wedding-planning assistant whose Google Cloud project will host a bucket that Anthropic writes into.

Not entirely. In Enterprise Frontier Safeguards (EFS, beta), customer-owned storage puts Sealed Safety Data in your bucket, and on Google Cloud Storage the bucket is also prepared for Transcripts and Safety Cases. Those files aren't sealed: whoever downloads one can read it. Holding the Viewer role on the project is sufficient to download objects from every bucket in it. People with Editor or Owner can additionally change or delete the objects.

Review who holds those three roles before choosing the project. Put more than one Anthropic organization in a single project only if you accept that access.